**I'm new to Tines 3B and one of my workflow steps has to talk to an outside app. Can Claude set that up for me through the connector, or is it only for editing steps?**

Claude can set it up. The Tines 3B connector lets Claude connect workflow steps to third-party apps and test those connections. The same capability area covers skills: Claude can create or publish reusable Agent Skills. The connector's tool list includes `connect_step_to_app`, `disconnect_step_from_app`, `get_connector_docs`, and `create_skill`. You sign in with your own 3B account over OAuth, so Claude makes these connections with your permissions, in the spaces you can access.